**The `mcp-proxy` service's flags and mounts**

`mcp-proxy` is the proxy service in the Docker Compose file for a Claude Enterprise MCP tunnel. It starts with a config path and the tunnel domain, and it bind-mounts exactly three files, all read-only with `create_host_path: false`. The list stays this short because the proxy must not read the certificate authority (CA) key or the connect token.

```yaml
    command: ["-config=/etc/mcp-gateway/config.yaml", "-tunnel-domain=${TUNNEL_DOMAIN:?}"]
    volumes:
      - {type: bind, source: ./config/mcp-proxy.yaml, target: /etc/mcp-gateway/config.yaml, read_only: true, bind: {create_host_path: false}}
      - {type: bind, source: ./data/tls.crt, target: /data/tls.crt, read_only: true, bind: {create_host_path: false}}
      - {type: bind, source: ./data/tls.key, target: /data/tls.key, read_only: true, bind: {create_host_path: false}}
```